# Questions and Answers: How plugin-dev's Example Commands Structure Their Prompts

These answers draw on example Claude Code slash commands in the command-development skill of plugin-dev, a plugin in Anthropic's claude-plugins-official repository. `$1` stands for a command's first argument, and `${CLAUDE_PLUGIN_ROOT}` gives a portable path to the plugin's own files.

**How can a command get a standardized output format?**
By supplying a template. `commands/gen-api-docs.md` loads `@${CLAUDE_PLUGIN_ROOT}/templates/api-documentation.md` together with the user's API source, `@$1`, and asks for complete API documentation that follows the template.

**How does a command pull in the project's current state?**
`commands/deploy.md` runs inline bash for the git state and the build info:

```markdown
Current git state: !`git rev-parse --short HEAD`

Build info: !`cat package.json | grep -E '(name|version)'`
```

A seven-step checklist comes afterwards: validate the configuration, build, run pre-deployment tests, deploy, run smoke tests, verify success and update the deployment log.

**What does a release workflow ask Claude to report?**
`commands/release.md`, which declares `allowed-tools: Bash(*), Read`, takes a version as `$1` and runs four plugin scripts one after another: pre-release validation, artifact build, test suite and packaging. The report covers failures or warnings, where the artifacts are, test results, next deployment steps and, if needed, a rollback plan.

**How is an agent's job bounded?**
`commands/deep-review.md` spells out five duties for its code-reviewer agent: static analysis, security audit, performance review, best practices and documentation check. It also names the files the agent can use, which are `config/lint-rules.json`, `checklists/security.md` and `docs/performance.md`, each written under `${CLAUDE_PLUGIN_ROOT}`.